# Two places to handle a failing tool: Python and C# compared

A tool error in the tool runner, the beta SDK helper that automates Claude's tool-use loop, passes two points where code might act on it: inside the tool, and between the tool and Claude. If neither is used, the runner catches the exception and sends Claude a tool result with `is_error: true`. That result holds the exception's message, plus its type in Python, and omits the full stack trace.

Python offers the second point. `generate_tool_call_response()` returns the pending results as a dict shaped `{"role": "user", "content": [...]}`, ahead of their delivery to Claude:

```python
for message in runner:
    if message.stop_reason == "tool_use":
        tool_response = runner.generate_tool_call_response()
        if tool_response is not None:
            for block in tool_response["content"]:
                if block.get("is_error"):
                    raise RuntimeError(f"Tool failed: {json.dumps(block['content'])}")
```

Raising ends the loop. Logging and carrying on leaves the error for Claude to handle.

C# has no hook at the second point, so control moves into the tool body. Throwing `BetaToolError` there produces a `tool_result` with `is_error: true` and content of your choosing. This is the `Run` member of a `BetaRunnableTool`, where `CallExternalWeatherService` is application code:

```csharp
Run = async (toolUse, cancellationToken) =>
{
    try
    {
        return await CallExternalWeatherService(
            toolUse.Input["location"].GetString()!,
            cancellationToken
        );
    }
    catch (HttpRequestException ex)
    {
        throw new BetaToolError($"Weather service unavailable: {ex.Message}");
    }
},
```

Logging differs as well. Whenever a tool raises an unhandled exception, the Python SDK writes the whole exception and its stack trace through the standard `logging` module. No other SDK logs a failed tool, so a C# developer adds a log statement to that `catch` block before throwing.